A wedding venue's booking inbox is answered by a Claude-powered assistant, and the freelancer improving it wrote a hard stop into her plan. With one run left, the score is still rising and she has not yet tried adding the venue's seasonal calendar. She prepares to wrap up anyway.

Eval hill-climbing through `/claude-api hillclimb` does close every round by checking the stopping condition agreed in the plan, but it treats the budget as a guide and not as a wall. Two signs justify raising an extension as the limit approaches: a score that is still climbing, or an obvious idea left untried. She has both, so she tells the venue owner and offers to extend.

The climb has to be real. If recent rounds only drifted within overlapping intervals, that suggests a plateau, and categorizing the remaining failures comes before another content round.